# First lesson: the smallest proxy configuration and where it goes

Before touching any file for the Claude Enterprise MCP tunnel stack, check whether you already have a research preview tunnel in claude.ai. Its page carries a **Beta** badge or **Beta token**, or lacks a **Connect tokens** section. If that describes your tunnel, begin with the path for upgrading from research preview.

## What the proxy requires

`mcp-proxy` needs one field, `routes`, and supplies no default for it. Each entry pairs a route name with a `scheme://host:port` value. A value such as `http://10.0.3.9:8080/mcp` breaks the rule because it includes a path. Spelling counts too: any unrecognized key prevents the proxy from starting.

## Where the field lives

Docker Compose reads it from `config/mcp-proxy.yaml`:

```yaml
routes:
  wiki: http://10.0.3.9:8080
```

Helm takes the same lines in `values.yaml`, indented under `gateway.config`:

```yaml
gateway:
  config:
    routes:
      wiki: http://10.0.3.9:8080
```

## Growing the file

Optional fields are written with dots that mark nesting, so `upstream.tls.ca_file` means `ca_file` inside `tls` inside `upstream`. Keep a single `upstream` key and merge new lines, such as `allowed_ips`, into it. That key is at the top level of the file on Compose and under `gateway.config` on Helm.

The `ca_file` field names a CA bundle, and the file itself has to be mounted in the proxy's container. Compose users add a read-only bind mount to the `mcp-proxy` service. Helm users set `gateway.extraVolumes` together with `gateway.extraVolumeMounts`.